Claude Platform's Files API does not qualify for HIPAA coverage. The feature, which uploads, lists, retrieves and deletes files at `/v1/files` and identifies each one by a `file_id`, has the HIPAA status "Not eligible". No further detail or exception accompanies that status. A developer whose work needs HIPAA coverage therefore cannot count the Files API among the eligible features, even though it is available on every model.